# Margin Notes on a Draft Plan for a Hindi Recipe Assistant

A junior developer drafted a plan for a cooking assistant on Claude that replies in Hindi. A senior colleague annotated three lines.

> *Draft:* "Task 1: enable the multilingual feature before the first request."

**Note:** Remove this task. Multilingual support, Claude's ability to read and write most world languages that use standard Unicode characters, is always on in the Messages API and always on in Managed Agents. Replace it with a task to state the reply language in the system prompt, as in this Python SDK call:

```python
import anthropic

client = anthropic.Anthropic()

message = client.messages.create(
    model="claude-sonnet-5-6",
    max_tokens=1024,
    system="Always respond in Hindi, regardless of the language the user writes in.",
    messages=[{"role": "user", "content": "How long should I soak lentils?"}],
)

print(message.content)
```

> *Draft:* "Our prompt engineering notes were written for English, so they are out of scope."

**Note:** Keep them in scope. General prompting techniques carry over to multilingual work with Claude and improve what it produces in other languages. Add the language-specific practices on top of them: name the input and output languages, submit Hindi text in its native script rather than transliteration, and account for cultural and regional context.

> *Draft:* "Pick the model tier on Hindi quality alone."

**Note:** Quality is one side of the comparison. When you compare Claude model tiers for a multilingual application, weigh that quality against cost and latency. The snippet above uses Claude Sonnet 5.6 as a starting point, so compare it with another tier, such as Claude Haiku 5.5, on all three before settling.